Part 4 of the cold-start interview in Anthropic's commercial-legal plugin collects seed documents, the templates and signed agreements that show a team's positions. Before requesting them, Claude asks one infrastructure question: where do fully executed contracts actually live? The location matters because the weekly sweeps of two agents, deal-debrief and renewal-watcher, crawl it to find recently signed agreements and upcoming cancel-by dates. The question suggests a CLM (contract lifecycle management) system, a shared Drive folder or a SharePoint library as possibilities.